To stop sessions from using an end user's stored third-party secret in the Claude Managed Agents beta, delete the credential or delete the vault that contains it. While they exist, they can be referenced at session creation by every API key with access to the workspace. This reach follows from the fact that vaults and credentials are workspace-scoped resources.